Priya, an equity research associate, has a covered company's quarterly numbers collected and wants to know how much of her afternoon the interpretive work will take and what it should include. The earnings-analysis skill, part of the earnings-reviewer agent plugin in Anthropic's financial-services GitHub repository, calls this step Phase 2 (Analysis) and budgets 2-3 hours for it.

Phase 2 has four tasks. It performs beat/miss analysis, meaning whether results beat or missed estimates, for each key metric. It breaks results down by segment, geography and product. It analyzes margins and guidance. Finally, it updates the financial model and estimates. The skill's file references/workflow.md holds the detailed analysis framework. What results is draft analyst work product, which the repository stages for review by a qualified professional.